# Troubleshooting the Claude Desktop policy on managed computers

These entries cover macOS and Windows computers that run Cowork (local mode) under the HIPAA configuration with a Claude Desktop policy, the settings that a device management tool installs on each computer. Begin every investigation by quitting Claude Desktop and reopening it, because the app applies policy keys at startup.

**Members see "Sign-in is blocked by this device’s configuration".** The deployed `forceLoginOrgUUID` value is one that Claude Desktop can't read as an organization ID. Nobody can use the app on that computer in this state. Deploy the correct ID.

**A plugin's local MCP server no longer loads.** This is expected when `isLocalDevMcpEnabled` is `false`. The key blocks members from adding local MCP servers to chat or Cowork, and it also stops the ones that plugins provide, including plugins from your organization. The same value makes Claude Desktop skip the setup that connects it to the Claude in Chrome extension.

**A feature is off, but the cause is unclear.** Opening claude.ai/desktop/settings/desktop/extensions in a browser on that computer makes Claude Desktop show "Extensions are disabled on this device". Once that check passes, claude.ai/desktop/settings/desktop/developer brings up a notice that developer MCP servers are disabled on this device. Neither message names the setting responsible. Go to **Help > Troubleshooting > Generate Diagnostic Report** and click **Export to file**. In the saved `.zip`, `managed-config.txt` lists `isLocalDevMcpEnabled` and `isDesktopExtensionEnabled` with their values, and marks a value as a default when the policy didn't set it.

**The report contains no `managed-config.txt`.** Claude Desktop read no key from the policy.